Sometimes the code that executes custom tools for a Claude Managed Agents (beta) session should stop when the application says so, and not because it sat idle. In the TypeScript SDK, the session tool runner has an idle timeout that a zero value switches off, leaving shutdown to a `runner.abort()` call once the turn is over. The setting is `maxIdleMs: 0`, passed when the runner is created.

```typescript
// runTests is a betaZodTool tool
const runner = client.beta.sessions.events.toolRunner(session.id, { tools: [runTests], maxIdleMs: 0 });
```